**Questions and Answers on Tines 3B**

*How does Tines 3B describe itself?*
Its listing on the Claude Marketplace presents it as "the complete environment for enterprise AI." The listing says that teams across an organization gain a secure way to build, deploy and operationalize software, and that they can apply AI across business systems, data and organizational knowledge.

*What work can Claude do through it?*
Teams connect Claude to the systems and data that they depend on. The example tasks given are investigating threats, processing requests and preparing reports, and the list is not exhaustive.

*Who keeps watch over what gets built?*
IT and Security teams do. According to the listing, they receive centralized oversight covering credentials, execution, usage and costs, and that oversight comes without restricting who is able to build.

*Can a company pay Anthropic for the Claude usage?*
Yes, through linked billing, which is in beta. It is open to a customer whose Claude Platform organization is billed directly by Anthropic. The customer links that organization in Tines 3B, and Anthropic then issues the bill for Claude usage on the platform.

*Which payment options and limits apply to linked billing?*
A customer can use an Anthropic commitment that it already has, or it can pay as it goes. There are two caveats: some credits can't be used, and any subscription charged by Tines 3B is billed separately.